Answering a tool call with `status: "running"` and sending the outcome later works only on certain Claude models. From Opus you can use `claude-opus-4-8`, `claude-opus-5`, `claude-opus-5-5` or `claude-opus-5-6`; from Sonnet, `claude-sonnet-5`, `claude-sonnet-5-5` or `claude-sonnet-5-6`; from Haiku, `claude-haiku-5-5`. The remaining six are `claude-fable-5`, `claude-fable-5-1`, `claude-fable-5-2`, `claude-mythos-5`, `claude-mythos-5-1` and `claude-mythos-5-2`. Confirm your platform too, since not all of them carry every model. These are the models for async tools on the Messages API.